**Spot the three flaws: a tool-result request in Python**

The code below continues a tool loop on the Messages API with Claude Opus 5.6 and interleaved thinking, Claude's reasoning between tool calls. `first_blocks` holds the content blocks of Claude's previous response as dictionaries, including a `get_record` call with `"input": {"id": "MUG-7"}` and the ID stored in `tool_use_id`. Find three flaws before reading on.

```python
client = anthropic.Anthropic()
response = client.messages.create(
    model="claude-opus-5-6",
    max_tokens=16000,
    thinking={"type": "adaptive", "display": "summarized"},
    tools=[{
        "name": "get_record",
        "description": "Get a product or supplier record by ID.",
        "input_schema": {
            "type": "object",
            "properties": {"id": {"type": "string"}},
            "required": ["id"],
        },
    }],
    messages=[
        {"role": "user",
         "content": "Will product MUG-7 sell out before a reorder lands?"},
        {"role": "assistant",
         "content": [b for b in first_blocks if b["type"] == "tool_use"]},
        {"role": "user", "content": [
            {"type": "tool_result", "tool_use_id": "MUG-7",
             "content": "stock: 140, sales by week: 20, 35, 61"}]},
    ],
)
for block in response.content:
    match block.type:
        case "thinking":
            print(f"Thinking: {block.thinking}")
        case "tool_use":
            print(f"Tool call: {block.name}")
        case "text":
            print(block.text)
```

**What is correct.** The client, model, `max_tokens`, `thinking` setting and the `get_record` definition with its required string `id` are fine. So is the three-message order of question, assistant tool call and user tool result.

**Flaw 1: the filter.** Keeping only `tool_use` blocks discards any thinking. The earlier response must go back whole, so the assistant content should be `first_blocks`.

**Flaw 2: the ID.** `"MUG-7"` is the tool's input, a product code. The `tool_use_id` field has to carry the `id` of the `tool_use` block, so the fix is `"tool_use_id": tool_use_id`.

**Flaw 3: the missing guard.** A thinking block with empty text would print a bare label. Writing `case "thinking" if block.thinking:` skips such blocks, while the `"tool_use"` and `"text"` cases stay as they are.